To learn how people feel about a brand, and which topics are behind the positive or negative talk, a user can ask Claude a single question: "What's the current sentiment around my brand?" That outcome is the one promised by the Claude marketplace listing for the social listening app that supplies the data. The app in question is Brand24, which lets Claude answer from the user's own Brand24 data.